Claude's monthly recap, on the Reflect page for Free, Pro, Max and Ultra plans with memory on, includes a narrative summary and a topic breakdown with percentages. Claude generates both from your chats and from your sessions and tasks in the cloud, so occasional inaccuracies can occur in the proportions or the narrative. If something looks wrong, use the thumbs feedback on the page to report it.